Anthropic's mcp-builder skill, a guide to creating MCP (Model Context Protocol) servers, picks a transport according to where the server runs. For remote servers it recommends streamable HTTP using stateless JSON, which it describes as simpler to scale and maintain than stateful sessions and streaming responses. For local servers it recommends stdio. Both choices are part of the skill's recommended stack, together with TypeScript as the language.